**Is a Managed Agents outcome evaluation still running or stuck?**

A client of the beta Managed Agents API may see `span.outcome_evaluation_start` for an outcome and then wait without seeing `span.outcome_evaluation_end`. From those two events alone, a working evaluation and a stuck one look the same. Managed Agents fills that gap with a heartbeat that repeats periodically for as long as the evaluation cycle is in progress. Its `outcome_id` names the outcome being graded and its `iteration` names the revision cycle. In the results of List Events (`GET /v1/sessions/{session_id}/events`), the heartbeat has the type `span.outcome_evaluation_ongoing`.